**Q: I'm new to the ticket-deflector skill in Anthropic's Small Business plugin. I assumed it writes the reply first and then checks it against policy. Is that how the refund-denial example works?**

No, the order is the reverse. The example, deny-refund-request.md, labels the policy check "the step that decides this reply" and reads policy before any drafting. It consults two things: the written refund policy and the relevant help-centre article. In the sample scenario, the policy accepts returns within 60 days of purchase, so a fourteen-month-old mixer cannot be refunded. The article "Appliance warranty claims" shows a two-year manufacturer warranty on motor and gearbox failure, with the business filing the claim on the customer's behalf. The check thus rules out the refund and finds a remedy that costs the customer nothing.